**`launch-shape-waivers` input of scan-plugins**

`launch-shape-waivers` is an input of the scan-plugins GitHub Action (anthropics/claude-plugins-community). It points to a repo-local file of exceptions for the static pin check, which flags MCP servers launched with floating package specs such as `@latest`. The waivers are package-grained, and the action's `action.yml` describes the line format. A waiver file clears an entry only under a strict condition: every floating spec of that entry must match an adjudicated prefix, or the finding stands.